**Q: One flag to cut web access tools from my agent, or more than one? Go SDK, Claude Managed Agents, and I want the rest of the agent toolset left alone.**

It takes two entries, because web fetch and web search are configured individually. Keep the agent toolset element in `Tools` and fill its `Configs` field, a `[]anthropic.BetaManagedAgentsAgentToolConfigParamsUnion`, with one `OfWebFetch` item and one `OfWebSearch` item, each set to disabled:

```go
OfAgentToolset20260401: &anthropic.BetaManagedAgentsAgentToolset20260401Params{
    Configs: []anthropic.BetaManagedAgentsAgentToolConfigParamsUnion{
        {OfWebFetch: &anthropic.BetaManagedAgentsWebFetchToolConfigParams{Enabled: anthropic.Bool(false)}},
        {OfWebSearch: &anthropic.BetaManagedAgentsWebSearchToolConfigParams{Enabled: anthropic.Bool(false)}},
    },
},
```

`Enabled` is written with the `anthropic.Bool(false)` helper. The agent keeps its agent toolset, minus those two web tools. This configuration is part of `anthropic.BetaAgentNewParams`, sent with the beta call `client.Beta.Agents.New`.